# Tracing a rejected invitation through a Claude agent, step by step

This trace follows one request through a calendar agent that uses the Anthropic Python SDK, the model `claude-opus-5-6` and a hand-written tool loop.

**1. The request.** A user asks for a one-hour all-hands on Monday, March 30, 2026 at 10am and lists 15 email addresses.

**2. The call.** Claude answers with a `tool_use` block, its request to run a tool, naming `create_calendar_event`.

**3. The refusal.** The application's dispatcher, `run_tool`, checks the guest list:

```python
if "attendees" in tool_input and len(tool_input["attendees"]) > 10:
    raise ValueError("Too many attendees (max 10)")
```

The same function raises `ValueError(f"Unknown tool: {name}")` when it does not recognize a tool name.

**4. The catch.** Each execution sits inside `try/except`, so both branches produce a `tool_result` block:

```python
try:
    result = run_tool(block.name, block.input)
    tool_results.append({"type": "tool_result", "tool_use_id": block.id,
                         "content": json.dumps(result)})
except Exception as exc:
    tool_results.append({"type": "tool_result", "tool_use_id": block.id,
                         "content": str(exc), "is_error": True})
```

Compare the two dictionaries. Type, ID and `content` appear in both, and only the failing branch adds `"is_error": True`. Here `content` holds the text "Too many attendees (max 10)".

**5. The reply.** After an error result, `claude-opus-5-6` has three kinds of move: retry with fixed input, ask the user a clarifying question, or describe the limit. The expected reply in this case describes the limit and hands the choice back:

```text
I tried to schedule the all-hands but the calendar only allows 10 attendees per event. I can split this into two sessions, or you can let me know which 10 people to prioritize.
```